**Cache breakpoint on the wait tool: allowed?**

The async-tools wait entry sits last in my `tools` array, which is where I put `cache_control` for prompt caching. I heard this tool rejects extra properties. Claude Messages API.

**Answer:** `cache_control` is the exception, so your setup is fine. It's optional on the wait tool (`wait_20261101`), just as on any tool. What you heard applies to the rest of the optional tool properties: the wait tool accepts none of them, and the API returns a 400 error for any. That includes `strict`, `defer_loading`, `allowed_callers` and `eager_input_streaming`.

Besides `type` and `name`, then, the entry can carry `cache_control` and its own optional `max_wait_seconds`. The wait tool needs a model that supports async tools, which means Claude Opus 4.8 or newer.